**Two long type names, one meaning**

Reviewing a teammate's pull request, Kenji, a developer at a travel-booking startup, comes across two nearly identical type names from Anthropic's beta Managed Agents API for Amazon Bedrock. He wonders whether they describe different things and whether the code must treat them separately.

They are the same type. The API reference defines one as equal to the other:

```
BetaManagedAgentsBedrockSessionThreadAgentEntry = BetaManagedAgentsBedrockSessionThreadAgent
```

The only difference in the names is the `Entry` suffix on the first. Its description reads "The resolved agent a `session_thread` runs." A `session_thread` is a thread that belongs to a session, addressed by a session ID and a thread ID. Kenji can therefore read `BetaManagedAgentsBedrockSessionThreadAgentEntry` as `BetaManagedAgentsBedrockSessionThreadAgent` wherever it appears: either name stands for the resolved agent that the thread runs.